**Pre-flight checklist for a zero-token request to the Claude Messages API**

A request with `max_tokens: 0` pre-warms the prompt cache: the API reads the prompt, writes the cache at any `cache_control` breakpoint and returns without generating text. Copying a production payload and changing only `max_tokens` can fail, because several settings promise output that a zero-token budget cannot deliver. Check each item before sending.

1. **Is streaming off?** `stream: true` leads to an `invalid_request_error`.
2. **Is extended thinking absent?** A request with `thinking.type: "enabled"` is refused with the same error.
3. **Are structured outputs absent?** Setting `output_config.format` asks for formatted output, and the request is rejected.
4. **Is tool use unforced?** A `tool_choice` of `{"type": "any"}` or `{"type": "tool", ...}` demands a tool call, which is output too, so either value produces an `invalid_request_error`.
5. **Is this a direct call?** `max_tokens: 0` is rejected inside a Message Batches request. Pre-warming exists to lower time-to-first-token, which does not apply to batch processing, and an entry written during a batch would likely expire before the follow-up request runs.

Item 2 needs extra care. The thinking configuration and `output_config.effort` are rendered into the prompt, so the pre-warm should use the same values as the real requests. Removing extended thinking only from the warm-up avoids the error, but it can write an entry that the real traffic never hits.

After a successful call, `usage.cache_creation_input_tokens` in the response confirms whether a cache write took place.